**Staging refusal, production retry: will the credit apply?**

*Our staging and production traffic live in separate Claude API workspaces. A replay tool resends refused staging calls through production with the credit token attached.*

The API will reject those replays. Fallback credit is a beta (header `fallback-credit-2026-07-01`) in which a refusal carries a token for a retry on another model, and that retry has to come from the workspace whose request was refused. Sent from any other workspace, it gets a 400 `invalid_request_error`:

```text
fallback_credit_token: does not belong to this workspace
```

Point the replay tool at the staging workspace for staging refusals, and resend within the token's 5 minutes. Claude Models on Google Cloud (Google managed) and Amazon Bedrock have no workspaces; there the token is bound to your caller identity.